**Vertex endpoints in the Anthropic Ruby SDK**

Vertex support in the Anthropic Ruby SDK covers more than one kind of endpoint, and each arrived in its own release. The global region endpoint was added in version 1.2.0 on 2025-07-18. The US multi-region endpoint followed in version 1.28.0 on 2026-04-03. An EU region for Vertex came shortly afterward, in version 1.33.0 (2026-04-10).